**Q: I'm new to the Zoom Video SDK. Is there a built-in way for participants' apps to pass their own data to each other, and what would I use it for?**

Yes, that is the job of the command channel. The Linux example in the partner-built Zoom plugin, found in Anthropic's knowledge-work-plugins repository on GitHub, describes it as a way to exchange custom data between participants who are in the same session. It names four use cases:

- Application-specific signaling
- Session transfer or waiting room coordination
- Real-time collaboration data
- Custom control messages

The payload is a string that your application defines. In the plugin's sample code, a bot sends `{"type":"hello"}` to everyone once the channel connects, and it replies with `{"type":"pong"}` to any participant whose command contains `"type":"ping"`.